Brands that want to automate complicated analyses of how they acquire customers, retain them, convert them and run their operations can use AI agents built on Claude. The company offering these agents to brands of every size is Triple Whale, which Anthropic's Claude Platform case study lists as a small company in the ecommerce industry, located in North America.